`screenshot` is a tool in the browser toolset of Anthropic's beta Messages API, and it captures the current browser viewport. Its input type, `BetaBrowserScreenshotInput`, has just one field: `tab_id`, an optional string or null. The tool appears as a `BetaBrowserScreenshotToolUseBlock` with `name: "screenshot"` and `toolset_name: "browser"`.

```json
{
  "type": "tool_use",
  "id": "example_id_1",
  "name": "screenshot",
  "toolset_name": "browser",
  "input": {}
}
```